Dev, a junior engineer, typed the locations of his key and certificate files straight into `gateway.yaml`. His certificate file also has the issuing certificates appended. The Claude apps gateway doesn't come up.

Both choices conflict with how the `oidc.client_assertion` block works for certificate client authentication (`private_key_jwt`, Claude Code v2.1.284 or later on the gateway server). The `private_key_pem` and `certificate_pem` values are PEM contents, not file paths, so mounted files are loaded with `${file:/path}`:

```yaml
  client_assertion:
    private_key_pem: ${file:/etc/gateway/idp-client.key}
    certificate_pem: ${file:/etc/gateway/idp-client.crt}
```

The gateway also refuses to start unless `certificate_pem` is a single PEM certificate, without the rest of its chain, whose public key matches `private_key_pem`. Dev trims the file down to the one certificate, confirms that it belongs to his key, and restarts.